A support team is reorganizing its memory store and moving notes to new folders. Aisha maintains scripts that refer to particular memories, and she needs a handle that survives the move.

The path will not do, because the path is what changes. The stable handle is the `id` attribute on each item listed by the `anthropic_beta_memories` data source of the Anthropic Terraform provider (public beta). It is the unique ID of the memory, in the form `mem_...`, and it stays the same when the memory's path changes.

This is also the ID to pass to retrieve, update or delete the memory. Aisha lists the store, reads `id` from the entries of `items`, and records those values in place of paths. She takes care not to confuse it with `memory_store_id` (`memstore_...`) or `memory_version_id` (`memver_...`), which identify the store and a version.